An IT team at a hotel chain runs a dashboard that lists every plugin in its Claude Enterprise organization. One morning the page loads without an error, yet the titles, descriptions, and release notes are all blank.

The chain uses a customer-managed encryption key, a key that it controls itself, and this symptom matches what the Plugins API does while that key is unavailable. Reads and lists, such as `GET /v1/organizations/plugins`, normally still succeed. Five encrypted fields come back as `null`: `display_name`, `description`, `manifest_version`, `release_notes`, and `components`. Everything else in the response is returned as usual.

A successful status is therefore no proof that the key is healthy. The dashboard can keep rendering rows from the fields that remain and show a placeholder in the five blank ones. The team should check the state of the key, since restoring it brings the values back.